Seventeen tools appear on the Claude marketplace listing of one plugin for planning, booking and managing business travel. Apart from those for flights, hotels, cars, preferences and loyalty programs, the list holds `read_skill`, `task_status`, `cancel_booking`, `get_bookings` and `get_booking_detail`. The plugin that publishes this set of 17 named tools is Otto Travel.